A travel coordinator opens a consent link from her booking agent, gets pulled into a call, and later finds that the page no longer works. The app's developer looks for a "resend link" operation to put behind a button.

In Claude Managed Agents on Amazon Bedrock (beta API), the link came in an `agent.mcp_elicitation` event, an MCP server's request for a person to act. When the person needs a new link, the application sends a `user.mcp_elicitation_response` whose response type is `accept`. The service then makes the tool call again with the same input.

A new link is not guaranteed. It comes only if the MCP server asks again, as a new `agent.mcp_elicitation` event. The developer should also know that if the first call already changed something, that change can happen twice. Sending `decline` or `cancel` would end the tool call with an error result.